A figure of 44.5% for Apple's Q3 FY2023 came with its arithmetic attached: $81,797 million in total net sales minus $45,384 million in total cost of sales, divided by $81,797 million. Claude Haiku 5.5 wrote out both the general formula and this substitution while serving as an extraction sub-agent, so a reader can check the result. The number is the gross margin calculation displayed in the Claude Cookbook recipe "Using Haiku as a sub-agent".